**Several teams, one Claude Code managed policy**

Suppose one team owns the telemetry part of an organization's Claude Code policy and another owns the security part. Rather than both changing a single `managed-settings.json`, each team can keep a separate file for its own portion. Those files go in a directory named `managed-settings.d/`, created next to `managed-settings.json` in the operating system's Claude Code system directory. On Linux the layout looks like this:

```text
/etc/claude-code/managed-settings.json
/etc/claude-code/managed-settings.d/10-telemetry.json
/etc/claude-code/managed-settings.d/20-security.json
```